**If a model is in both `inferenceModels` and `deniedModels`, which wins?**

*The first entry of our model list is an Opus model, and someone just added Opus to the deny list in Claude Desktop on third-party (3P).*

The deny list wins. A model named in `deniedModels` (available in Claude Desktop 20.10192.0 or later) is left out of the picker even when `inferenceModels` includes it, and Claude Desktop won't start a chat, task, or Code session on it.

The first entry of `inferenceModels` is normally the default model. Because yours is now turned off, the default becomes the next model in the list that isn't off.